**Q: I've been running security assessments for years, and I assumed the Horizon3 NodeZero plugin for Claude was just a read-only viewer for old reports. Is that right?**

No, it does more than read past results. The Horizon3 NodeZero plugin's listing in the Claude marketplace names three activities. Users can launch NodeZero autonomous pentests (penetration tests), they can search and analyze the results of previous pentests, and they can verify remediations, meaning they check that a fix resolved the problem. Looking through earlier results is only the second of those. Starting a new test and confirming a fix afterward are both part of what the listing says the plugin offers.